A case manager at an injury practice faces boxes of medical records and stacks of bills for each client, and has to find the facts that matter in them. She asks whether any vendor in her field has found a model that copes with that volume.

EvenUp spoke to this on Anthropic's Claude for legal teams page. It said PI law presents some of the toughest challenges for AI: reasoning across large volumes of medical records and billing data, identifying critical facts, and executing complex workflows with consistency and accuracy. According to EvenUp, Claude Opus 4.8 "delivers a new level of reasoning, reliability, and long-context performance." EvenUp said it adds proprietary PI data, domain expertise and purpose-built workflows on top of the model.